For Claude Code, the `ant` CLI serves as a route to your Claude API resources. The prerequisite is that the CLI is installed and authenticated. From there, you describe a task, and Claude Code issues `ant` commands, parses their structured output and uses what it finds to finish the request; custom integration code is not required. One such request is "List my recent agent sessions and summarize which ones errored." Another is "Upload every PDF in `./reports` to the Files API and print the resulting IDs."